Four ideas never ran during a speed study of a community theatre's programme-notes writer on the Claude API. One didn't suit the workload, one couldn't be used, one was already switched on, and one promised little. The developer marked all four "skipped".

The options table of a measured latency search, which compares many changes on an eval, uses the status "not tried" and requires a reason with it. The four cases map to "doesn't apply here", "not available", "already in the baseline" (the baseline is the current setup) and "small expected gain". One of these needs care: "not available" is confirmed on the lever's freshly fetched page, never on a cached availability list alone, because a skip is the one decision the eval never gets to correct. Further reasons cover scope and resources, such as "out of budget".